**Four assumptions that IAM on Claude Platform on AWS will prove wrong**

*"Read-only means metadata only."* The managed policy `AnthropicReadOnlyAccess` grants `Get*`, `List*` and `CallWithBearerToken`. The two wildcards cover the content itself, in every workspace: the bytes of files, the contents of skills and memory stores, batch results and the conversation history of sessions.

*"Denying `CreateInference` stops all model calls."* That action authorizes `POST /v1/messages`. Batches go through `POST /v1/messages/batches`, which has its own action, `CreateBatchInference`. A deny on either one leaves the other usable, so a full block names both:

```json
{
  "Version": "2012-10-17",
  "Statement": [
    {
      "Effect": "Deny",
      "Action": [
        "aws-external-anthropic:CreateInference",
        "aws-external-anthropic:CreateBatchInference"
      ],
      "Resource": "*"
    }
  ]
}
```

*"A role that can run inference can also run agents."* `AnthropicInferenceAccess` is the smallest managed policy that is enough for inference, synchronous and batch alike. It omits every Claude Managed Agents write action, meaning create, update, archive, delete, process and rotate. `AnthropicLimitedAccess` is the managed policy to attach when one principal needs inference together with all Managed Agents actions.

*"The `aws-external-anthropic:*` wildcard grants every action."* That depends on the statement's `Resource`. Some actions, `CreateWorkspace` and `ListWorkspaces` among them, are account-scoped. When `Resource` is a workspace ARN (the identifier ending in `workspace/wrkspc_...`), those actions are filtered out silently, although the wildcard matches their names. A service account that has to enumerate workspaces needs an additional `Allow` statement for `ListWorkspaces` whose `Resource` is `"*"`.